Most intermediate data in a chain of tool calls is used once and never again, yet it occupies Claude's context when each result is delivered there, as happens with standard tool use on the Claude API. An alternative keeps those results inside a running script that Claude wrote and passes back nothing except what the script finally outputs. That alternative is programmatic tool calling, abbreviated PTC.